**Q: A colleague told me that Wiz also ported a C++ library with Claude Code and that it even wrote assembly. Is that accurate?**

Your colleague is right. After migrating the Python library pypdf to Go, Wiz engineer Liron Levin completed a second migration with Claude Code. He converted fastText, a 20,000-line C++ data classification library, to Go in two days, and Claude Code wrote Go assembly code as part of the process. Anthropic's Wiz customer story reports that the result was 5,434 lines of verified Go code, which passed 100% of model validation tests.